**Deciding what happens when a Claude Code hook fails**

When a command hook in Claude Code fails, the action that set it off can either proceed or be stopped. From Claude Code v2.1.295 onward, the hook's author can state that choice on the handler: `"continue"` lets the triggering action go ahead, and `"block"` stops it. Either value goes in the field named `onFailure`, which a command hook isn't required to include.